# Briefing: attempts, retries and transport in the Anthropic Ruby SDK

The `anthropic` gem ships its own `Net::HTTP` transport and a retry loop, so one call can produce several attempts. CLAUDE.md in anthropics/anthropic-sdk-ruby records the transport slips that contributors should avoid.

**Signing happens on every attempt.** Clients that use SigV4 request signatures sign each attempt over the exact bytes sent. Enumerable and multipart bodies therefore have to be materialized first, and `encode_content` lets an already-encoded body through unchanged. Code that reused a signature across retries has shipped twice, and the result was 403s.

**Some requests cannot be retried.** When a body contains an `IO`, `can_retry` marks the request non-retryable on purpose, because pipes can't be rewound.

**Middleware sits inside the retry loop.** It runs once per attempt, is handed an immutable `APIRequest`, and sees an `APIResponse` whatever the status. To opt a failure into a retry, it uses `Errors::RetryableError`.

**Streaming has two transport details.** Streaming requests carry `accept-encoding: identity`; without it, all the events show up in a single burst at the end. Code that must exit `Net::HTTP#read_body` early does so with `throw`/`catch`, as `break` is not the way out.

**Platform clients may translate the protocol.** The Bedrock and Vertex clients do this in `adapt_request`: `model` goes into the URL, and `anthropic_version`/`anthropic_beta` go into the body. CLAUDE.md forbids rewriting a request that the caller built, but it regards this translation as mapping, so the prohibition does not apply to it.